SEP-2164, a Model Context Protocol (MCP) proposal created on 2026-01-28, moved the resource-not-found error code from `-32002` to `-32602` and rated the practical impact on MCP clients as minimal. Its reasoning rested on the inconsistency among SDKs at the time. A client sturdy enough to work across the existing SDKs was already doing one of two things: handling several error codes, or treating every error generically. The proposal acknowledged that the specified code was changing, but expected little practical effect on such clients.